**Options of `clear_tool_uses_20250919`**

Tool clearing on the Claude API (`clear_tool_uses_20250919`, beta header `context-management-2025-06-27`) replaces old tool results with placeholders and has five configurable options:

- `trigger`: the token threshold, default 100K
- `keep`: default 3 tool uses
- `clear_at_least`
- `exclude_tools`
- `clear_tool_inputs`

Left at its defaults, clearing starts at a lower token count than compaction, whose `trigger` defaults to 150K.